The `devicecode` endpoint starts Zoom's device flow, the authorization path for devices without browsers. The zoom-oauth skill in the partner-built Zoom plugin (anthropics/knowledge-work-plugins) shows the request:

```bash
POST https://zoom.us/oauth/devicecode?client_id={CLIENT_ID}

Headers:
Authorization: Basic {Base64(ClientID:ClientSecret)}
```

Zoom responds with `device_code`, `user_code`, `verification_uri` (`https://zoom.us/oauth_device`) and `verification_uri_complete`. The response also sets `expires_in` to 900 seconds, which is 15 minutes, and gives a polling `interval` of 5 seconds.